`subbly-coupons` is the part of the Subbly Ecommerce Toolkit plugin that creates, changes and retires Subbly coupons and discount codes. The offers it covers include percent or amount off, a first box that is free or discounted, free shipping, and free gift products with an order. It also deals with limits on who can use a code. The plugin, listed in the Claude marketplace, connects an AI assistant to the Subbly ecommerce platform.